When a user of the Claude for Office add-in needs nothing beyond the org-wide config, the organization's bootstrap handler, which the add-in calls at startup for per-user settings, can answer with an empty `{}`, and that response is valid. For other users, the handler should include just the keys whose values differ from the defaults in the manifest. The claude-for-msft-365-install plugin in anthropics/financial-services calls this returning a sparse response.